One line in the error dashboard of a comic-book lettering assistant matches nothing the team has seen before:

```
Access to this model requires an access grant your request does not have.
```

This text belongs to a rare form of HTTP 403 (`permission_error`) on the Claude API. The request passed the API's access check, and the model server then denied it. That sequence separates it from the usual result for a model that the organization cannot use, which is normally a 404 `not_found_error` with a message starting `model: <id>`.

The team should file the line under permission failures and keep it out of automatic retries, since a 403 is not retryable. The fix for a 403 is to check the organization's access and workspace settings in the Console.